Adaptive thinking lets a Claude model decide how much to think, steered by the effort parameter. Claude Fable 5.2, Claude Opus 5.6, and Claude Sonnet 5.6 each have the thinking specification "Adaptive (always on)". Claude Haiku 5.5 supports adaptive thinking as well, but its specification reads simply "Adaptive", with no "always on" qualifier attached.